Your choice between a confidential and a public client has to be recorded when you create an OAuth app for signing in with Claude (beta) in the Claude Console, and it goes in **Authentication mode**. The text that users read while approving a sign-in comes from **App name**. The app's capability should be limited to a single option, **Sign in with Claude for individuals**, selected under **What the app can do**.